**Someone told me L'Oréal runs more than a dozen AI agents around Claude for tens of thousands of staff. Accurate?**

That matches Anthropic's account. According to its article on the Enterprise AI Transformation Guide for Retail, L'Oréal built a multi-agent system, meaning one in which several AI agents cooperate, with Claude at the core. The system orchestrates 15+ specialized agents that work together to turn user questions into insights and visualizations. It does this for 44,000 employees across 150 countries. Anthropic lists L'Oréal among the organizations pulling ahead with AI.